**Q: I pasted a Claude batch snippet into my Python file and got `NameError` on `MessageCreateParamsNonStreaming`. All I have at the top is `import anthropic`. What's missing?**

Two imports, from two different modules of the Anthropic Python SDK. `MessageCreateParamsNonStreaming` comes from `anthropic.types.message_create_params`, and `Request` comes from `anthropic.types.messages.batch_create_params`:

```python
import anthropic
from anthropic.types.message_create_params import MessageCreateParamsNonStreaming
from anthropic.types.messages.batch_create_params import Request

request = Request(
    custom_id="request-1",
    params=MessageCreateParamsNonStreaming(
        model="claude-opus-5-6",
        max_tokens=16000,
        messages=[{"role": "user", "content": "Explain how tides work"}]
    )
)
```

A `Request` is one entry in a Message Batch, and it takes two values: `custom_id`, your label for the entry, and `params`, the Messages API parameters such as the model, token limit and messages.